**`download_dir` and `upload_roots`: three forbidden layouts**

`download_dir` and `upload_roots` (TypeScript: `downloadDir`, `uploadRoots`) set the download and upload directories in the file policy of Anthropic's browser toolset, which is in beta in the Python and TypeScript SDKs. The policy raises a configuration error in three cases: the download directory is an upload root, it lies inside an upload root, or an upload root lies inside it. Symlinks can slip past this test. Confirming that no symlink merges the directories or nests one within the other is left to you.